Automatic provisioning, in which an identity provider sign-in adds a person to a Claude Enterprise organization, can undo a member removal. If an administrator removes someone but leaves their identity provider account active, that person can be added back the next time they sign in. There is also a restriction on where removal happens. When the identity provider manages membership, it is the only place the member can be removed, and the Claude Admin API's `DELETE /v1/organizations/users/{user_id}` returns 400 under SCIM-managed membership.